**I've been stringifying my error objects before putting them in MCP log notifications, since I figured logs have to be text. Do I really need to?**

You don't. In a Model Context Protocol (MCP) `notifications/message` log notification, the `data` field is typed `unknown`, and any JSON serializable type is allowed there. A string message works, and so does a structured object with nested fields:

```json
{
  "level": "error",
  "data": {
    "error": "Connection failed",
    "details": { "host": "localhost", "port": 5432 }
  }
}
```

The only constraint on the value's type is that it can be serialized as JSON. The field itself is required. Keep in mind that this logging notification is deprecated as of protocol version 2026-07-28.